`wrong curve` is an example of the error a Claude API client can get when its TLS handshake with a host using P-384 keys fails. Two changes resolve it. The recommended one is enabling TLS 1.3, which the Claude API will require in the future. The alternative is enabling the P-384 curve, which TLS settings call `secp384r1`. Whichever change is made, the TLS versions and curves that are already enabled should stay on, since switching them off can break connections.